# Decision guide: four judgment calls in a DSAR

The dsar-response skill in the privacy-legal plugin of Anthropic's claude-for-legal repository settles several choices that arise in answering a Data Subject Access Request (DSAR).

**Is this request ours to answer?**
- *The company is a B2B processor:* check first. The person asking is usually the customer's end user, and the DSAR may belong to that customer. Many processor data processing agreements direct that DSARs be forwarded to the controller.

**How much proof of identity is appropriate?**
- *Tempted to ask for more:* excessive verification turns the process into a barrier, and regulators view that badly.
- *Tempted to ask for less:* weak verification can put someone else's data in a fraudster's hands.
- *Rule:* calibrate to the risk of the request.

**Should a doubtful exemption stay on the list?**
- *A good-faith basis exists:* Claude proposes the exemption and flags it if uncertain.
- *Dropping it would be a subjective call:* Claude leaves it in, and the attorney narrows the list. The skill's instruction is "Prefer the recoverable error." An over-asserted but plausible exemption can be corrected in attorney review, whereas disclosure leaves the exemption functionally gone.

**Can the letter be sent?** This branch applies when the user's configured role is Non-lawyer.
- *The user explicitly confirms attorney review:* the workflow proceeds.
- *No review has taken place:* the skill holds at the gate and writes a one-page brief for the attorney. It lists the right invoked, the regimes, the data located, what is withheld and under which exemption, the verification posture, the deadline and three questions to ask. A user who needs a lawyer is directed to the professional regulator's referral service.
- *Why the gate exists:* content, claimed exemptions and omissions are all open to regulator review, and a misstatement becomes enforcement exposure.